**Comparison: web and desktop skills in the Dx Reporting plugin**

Four skills in Dx Reporting, a Claude marketplace plugin for DevExpress XtraReports, deal with placing report viewers and designers inside an application. They differ by framework and by the DevExpress names that their descriptions mention.

**On the web**

`devexpress-reports-aspnetcore` targets ASP.NET Core MVC and Razor Pages. Its job is integrating the DevExpress Report Viewer and Report Designer, which includes configuring Program.cs with `AddDevExpressControls` and `ConfigureReportingServices` and registering client assets.

`devexpress-reports-blazor` targets Blazor apps and lists three modes: Interactive Server, WebAssembly and Auto. It is for adding, configuring and fixing report viewers and the Report Designer, and it covers components such as `DxReportViewer`, `DxDocumentViewer` and `DxReportDesigner`.

**On the desktop**

`devexpress-reports-winforms` brings DevExpress Reports into WinForms applications. Two tools divide the work there: `ReportPrintTool` shows a report viewer or print preview, and `ReportDesignTool` opens the built-in End-User Report Designer.

`devexpress-reports-wpf` covers DevExpress WPF Reporting on both .NET and .NET Framework. Its tasks include embedding `DocumentPreviewControl` in a WPF window and using `PrintHelper` for quick previews.

**Telling them apart**

An identifier in a project can point to the matching skill. A call to `ConfigureReportingServices` appears in the ASP.NET Core skill's description, while `DxReportViewer` belongs to the Blazor skill's list. For desktop previews, the WinForms skill names `ReportPrintTool` and the WPF skill names `PrintHelper` and `DocumentPreviewControl`.